A frontend developer on Windows has been pasting long directory listings into the chat so Claude knows where her scripts and configs live. Claude Code's Glob tool, in the default tool set on Windows, finds files by name pattern and makes that unnecessary. It accepts standard glob syntax, with `**` matching directories recursively:

```text
**/*.js          all .js files at any depth
src/**/*.ts      all .ts files under src/
*.{json,yaml}    .json and .yaml files
```

Matches come back ordered by modification time, and the number returned is capped. On a large repository, a broad pattern like `**/*.js` can reach that cap. When it does, the result carries a truncation flag, which tells Claude the list is incomplete so it can retry with a tighter pattern such as one limited to `src/`.